**Browser support in Anthropic's SDK: is it something I switch on per request with a header, or in the Developer Console?**

Neither. As released on August 22, 2024, browser usage was enabled by an option set in the SDK instantiation, meaning the place in your code where the SDK client is created:

```
dangerouslyAllowBrowser: true
```

Headers were involved, but on the response side. Anthropic added support for using the SDK in browsers by returning CORS (cross-origin resource sharing) headers in the Claude API's responses. So the feature had two halves: the Claude API sent back CORS headers, and the developer set `dangerouslyAllowBrowser: true` when instantiating the SDK to enable it.